**Building a voice assistant on the Claude API. The replies go to text-to-speech and I want the "..." gone. How should I word that?**

Tell Claude about the speech engine, not only the prohibition. With current Claude models (Claude 4.6 and later models, and Claude Haiku 4.5), an explained instruction is more effective than a bare rule. This wording is less effective:

```text
NEVER use ellipses
```

This wording is more effective:

```text
Your response will be read aloud by a text-to-speech engine, so never use ellipses since the text-to-speech engine will not know how to pronounce them.
```

The second version still forbids ellipses, and it adds the goal behind the ban. Claude can generalize from that explanation.